Kofi imports ceramics, and several of his suppliers prefer WhatsApp to email. He has connected Inkbox, the Claude marketplace plugin that gives an AI assistant its own email address and phone number, and he wants the assistant to read those suppliers' messages and answer them.

This depends on one condition. According to the Inkbox listing, the assistant can read WhatsApp conversations and reply to messages when WhatsApp is enabled for the user's Inkbox identity. That identity is the single one Kofi chose when he connected, and every action is scoped to its own data. If WhatsApp is enabled for it, he can ask the assistant to read a supplier's conversation and write a reply. Inkbox will not send that reply unprompted, since the assistant acts only when Kofi asks.